**Q: My users will certainly ask for things I never thought of, and half the time they'll leave out details. Which Claude API design copes with that?**

An agent copes better with both problems. In an agent, Claude receives a set of basic tools and formulates its own plan for completing the task. This lets it handle novel situations that weren't anticipated during development. When it needs more information, an agent can also ask the user for additional input.

A workflow, which is a predefined series of calls to Claude, is dedicated to specific types of tasks and depends on knowing the exact inputs. Be aware of the trade-off before committing: agents behave less predictably than workflows and have a lower successful task completion rate.